The `file_upload` event on a Claude for M365 `agent.query` span describes one file attached to that turn, using three attributes. `file_id` has the same value as `file.upload.file_id` on the file's `file.upload` span. `mime_type` is the file's MIME type, which can differ from `file.upload.mime_type`, the type the browser reported before the upload. `content_category` is `image`, `document` or `other`. Every OpenTelemetry collector that receives spans gets all three, whichever content categories it receives.